**The `kubernetes.io` claim and its neighbors**

`kubernetes.io` is a claim in the JSON Web Token projected into an EKS pod for Claude API Workload Identity Federation. It holds the namespace and the service account's `name` and `uid`. The cluster's OIDC issuer signs the token:

```json
{
  "iss": "https://oidc.eks.us-west-2.amazonaws.com/id/6FA42E7BFDE8549CB...",
  "sub": "system:serviceaccount:inference:inference-worker",
  "aud": ["https://api.anthropic.com"],
  "kubernetes.io": {
    "namespace": "inference",
    "serviceaccount": { "name": "inference-worker", "uid": "..." }
  },
  "exp": 1775524120,
  "iat": 1775523520,
  "jti": "..."
}
```

`sub` follows `system:serviceaccount:<namespace>:<service-account-name>`, and the `serviceAccountToken` projection sets `aud`.